A construction firm on Claude Enterprise closes its books monthly, and a developer wants a Python script that pulls November's Claude spend for each claude.ai project together with the code it is billed to.

One call to the Usage and Cost Analytics API does it, using the beta reports by project and project tag. A project tag is a label on a project; here its key is `cost_code`. With the latest Python SDK:

```python
client = anthropic.Anthropic()

rows = client.beta.organization.analytics.cost.list(
    starting_at="2026-11-01T00:00:00Z",
    ending_at="2026-12-01T00:00:00Z",
    group_by=["claude_project_id", "tags.claude_project[cost_code]"],
    limit=1000,
)
```

The client reads the Analytics API key, which needs the `read:analytics` scope, from the `ANTHROPIC_API_KEY` environment variable. If the firm's tag has another key, that key replaces `cost_code` wherever it appears, while `claude_project` is kept as written. Running the script for December means changing both dates.